Six new analysts start at an insurance broker on Monday, and their manager, Keiko, wants them working with Claude on day one. The company pays from its bank account, and she remembers waiting days for the first payment to go through, so she is considering having them shadow colleagues for a week.

She doesn't need that workaround. When a self-serve Claude Enterprise organization that pays by ACH bank transfer increases its seat count, Anthropic generates an invoice for the additional seats, but the new seats are available to use right away. The wait she remembers concerns plan activation: with ACH, the plan isn't activated until Anthropic receives the payment, which can take up to five business days. The broker can raise the seat count by six and pass the resulting invoice to finance.